**Q: Should I turn everything I ask Claude into a skill?**

No. When you need something done once, regular prompting is the right approach: explain what you want, provide context and refine the output. That works well for one-off tasks and exploratory work.

Skills, which package your approach to a task so Claude applies it automatically, pay off when the work comes back. They're active everywhere you work with Claude, so you aren't re-uploading materials or re-explaining standards each time. A single exploratory question calls for a good prompt, while a report you produce repeatedly to the same standards is a candidate for a skill. Skills need Code execution and file creation enabled.